Two servers supply Claude with data at a car-wash franchise. The membership server runs in the same Kubernetes namespace as the connection software, and a new equipment-sensor server runs elsewhere. Outbound traffic is already restricted. The developer plans to add only the sensor server to the allowed list, reasoning that the membership server has never needed an entry.

That plan would cut off the membership server. In the Helm chart of the Claude Enterprise MCP tunnel stack, `networkPolicy.egress.enabled: true` limits the tunnel pods' egress, and `networkPolicy.egress.mcpServers` names the allowed MCP servers. While the list is empty, all pods in the release's namespace are allowed, which is why membership lookups work today. A single entry switches that default off.

Both servers therefore get entries, as does any other server with a route, whatever its namespace. The policy applies only if the cluster's network plugin enforces NetworkPolicy.